For Claude Mythos 5.2, three capabilities define the shape of a request. The context window holds 1M tokens. Max output, the limit on a synchronous Messages API response, is 128K tokens. The input-to-output pattern is text and images in, text out. These apply to organizations verified through Anthropic's verification programs, the only ones able to use Mythos 5.2.